# Troubleshooting: my Programmatic Tool Calling agent makes more API calls than expected

**Symptom.** After moving a Python agent on the Claude API from traditional tool calling to Programmatic Tool Calling (PTC), where Claude writes code that calls tools from the code execution environment, the number of API calls is higher than you expected.

**Likely cause.** This outcome was anticipated in the Claude Cookbook's PTC tutorial of November 24, 2025, which analyzed mock travel expenses with `claude-sonnet-4-6`. It explained that PTC may take more calls in that example because the generated code was structured and sequential, for instance fetching expenses in one step and checking budgets in a separate one.

**Check how the count is produced.** The tutorial printed its call count by tallying assistant messages in the conversation history, stored in `conversation_ptc`:

```python
len([m for m in conversation_ptc if m['role'] == 'assistant'])
```

That expression returned 3 for the PTC run. The same tutorial's comparison table used other variables, `api_count_without_ptc` and `api_count_with_ptc`, and showed 4 for both approaches. Use one counting method for both agents when comparing them.

**Look at the other two metrics.** Call count was only one of three numbers the tutorial tracked, alongside total tokens and total elapsed time. The whole PTC run over the team's Q3 travel expenses finished in 34.88 seconds and consumed 15,919 tokens, against 35.38 seconds and 110,473 tokens for the traditional agent.

**Assessment.** The tutorial judged the increase in round trips to be minimal and far outweighed by PTC's token efficiency, particularly for large datasets that are heavy with metadata.